**Moving between two projects without extra bookmarks**

A freelancer splits her week between two projects for a home-renovation estimator: a quoting tool and a materials-list generator. Both live in the same Claude Platform organization, and she can't work out how to change which one the Claude Console is showing.

Each project is a workspace, the unit that Claude Platform uses to separate projects, environments, or teams in an organization. The control for changing it is the workspace picker in the Console's sidebar. To reach it, she first opens a page that belongs to a workspace. The Files page at `platform.claude.com/files` is one example. From there she uses the picker in the sidebar to choose the quoting tool's workspace or the materials workspace. As an organization developer, she has to have been explicitly added to each workspace she works in.